Programmatic tool calling is a Claude Platform feature that lets Claude call your tools from code. That code runs in the code execution container. The feature replaces the pattern in which each tool call takes its own model round trip, so the calls are made from within the code instead.